**When one Claude reply contains several JSON objects**

Searching for "{" and "}" stops being enough once a long, complicated prompt asks Claude for multiple JSON outputs. The fix is to give each output a label that code can find later. One example prompt, run on `claude-haiku-4-5`, requests a dictionary of athletes and sports followed by one more dictionary per athlete, and includes this instruction:

```
Put each of these additional dictionaries in separate <athlete_name> tags.
```

Wrapping JSON in XML tags this way is what the Claude Cookbook recipe "Prompting Claude for JSON mode", published March 3, 2024, recommends for complex prompts, and any Claude model can be used with it.